Two edits are waiting in Tomás's review queue at a publishing house. One fixes a typo in the editorial guidelines that the team gives Claude. The other renames the whole set of guidelines from one title to another. He wonders whether Terraform will treat them alike.

It will not. The guidelines are a Claude skill, a directory of files with a `SKILL.md` at its root, managed by the `anthropic_beta_skill` resource of the Anthropic Terraform provider. With this resource, changing a file publishes a new version of the skill, and that is what the typo fix does. Changing the `name` in `SKILL.md`, together with its directory, replaces the skill instead. The rename is the riskier edit, since replacing the skill deletes every published version. Tomás can approve the typo fix as a new version and give the rename a closer look.